The escalation-flagger skill, from the commercial-legal plugin in Anthropic's anthropics/claude-for-legal repository, requires Claude to be specific about who approves a contract issue: a person or a role, not a vague label such as "legal leadership." The approval request that it drafts, called the ask, contains what the contract says, what the team's playbook says, options with a recommendation, and a decision-by date.